Aiko sells handmade ceramics and uses an app on Claude Platform to draft answers to buyers. She has pasted four of her past exchanges into the prompt, yet nothing there says why. What she cares about is her warm voice and how brief she keeps things.

When adding examples to a Claude prompt, she should include a line that tells Claude which qualities of the examples to copy. For a coffee company whose replies come from a roaster named Sam, such a line reads "Match Sam's voice and length." Aiko's version goes just above her examples:

```text
Each example shows a buyer's message and the reply Aiko sent. Match
Aiko's voice and length.

<examples>
...
</examples>
```

The dots stand for her four exchanges. The first sentence says what the examples are, and the second names the two qualities Claude should take from them.